An online shop owner wants an automated check of her site's navigation, but one menu only opens when the pointer rests over it, with no click. She is using the Browser Automation Demo (`browser-use-demo`) from Anthropic's claude-quickstarts repository, and she knows that computer use, the general desktop-control capability, has an action called `mouse_move`.

The action she needs in the browser demo is `hover`. It moves the cursor without clicking, and the demo's README names tooltips and dropdowns as its uses. The README also notes that `hover` provides similar functionality to `mouse_move` for triggering hover states.

As one of the demo's mouse actions, `hover` accepts either a `coordinate` or a `ref`, which is an identifier for a page element. The `read_page` action returns the DOM tree with those refs, so the menu can be targeted by reference.